**Q: I assumed the Zoom plugin's classic scopes reference lists the division management scope as `division:write:admin`, but searching the file finds nothing. Isn't that what it's called there?**

Not in that file. The Zoom plugin's classic OAuth scopes reference, `skills/oauth/references/classic-scopes.md` in Anthropic's knowledge-work-plugins repository, spells the scope `division:wirte:admin`, with "wirte" where you would expect "write". That is why your search misses it. The entry sits under the Zoom User category and is described as "View and manage divisions". Its five associated APIs are Create a division, Update a division, Get a division, Assign a division and Delete a division. Get a division also appears under the read scope, `division:read:admin`, but List divisions and List division members are listed only under the read scope.